Yuki wrote a script line that ends with her plugin's folder, out of habit from other tools:

```bash
claude plugin eval --tag smoke ./plugins/linter
```

The linter plugin's folder isn't treated as the thing to test. In Claude Code's `claude plugin eval`, `--tag` accepts a list, so it reads `./plugins/linter` as one more tag.

The target, meaning the argument that selects the plugin and cases, has to come first:

```bash
claude plugin eval ./plugins/linter --tag smoke
```

Four options have this effect on a target that follows them. `--tag`, `--allow-tools`, and `--disallow-tools` each take a list of values. `--json` takes an optional path, so it would read the target as that path. Placing the target ahead of all four avoids the problem. The command needs Claude Code v2.1.269 or later, and `--disallow-tools` needs v2.1.299 or later.